**Can Claude see the capture date or location stored inside my photo file?**

*I'm sorting vacation pictures with the Claude API. The files have timestamps and camera details embedded, so I expected Claude to order them by date from that.*

That embedded information never reaches it. Claude does not parse or receive any metadata from the images passed to it, which means a date, location, or camera detail stored as metadata is unavailable when it answers. If those values matter to your task, read them from the files in your own code. Then include them in the request as `text` content blocks next to the matching `image` blocks, for example beside a short label such as `Image 1:`.